A freelance web developer is building a review screen for a counseling group. A clinician should be able to open one note that came from Zoom, change it, and save the change back. The developer wants to know which calls handle the opening and the saving.

The Zoom Healthcare API covers both on the same path, and the HTTP method decides which action takes place. The healthcare reference in the Zoom plugin, a partner-built Claude plugin in Anthropic's knowledge-work-plugins repository, lists them:

```
GET   /clinical_notes/notes/{noteId}
PATCH /clinical_notes/notes/{noteId}
```

The GET request gets a single clinical note, and its operation ID is `GetaClinicalNote`. The PATCH request updates a clinical note, and its operation ID is `UpdateClinicalNote`. In each case `{noteId}` is the placeholder for the note's identifier. Her screen would call GET when the clinician opens the note and PATCH when the clinician saves, both against the base URL `https://api.zoom.us/v2`.